**Tool Reference: The Five Tools of D&B Digital Audiences**

The D&B Digital Audiences plugin for Claude comes with five tools, which are the named functions that the plugin provides. Its Claude marketplace listing gives them in this order:

```
atportal_taxonomy_search_download
atportal_taxonomy_search_download_status
atportal_taxonomy_search_request
atportal_taxonomy_search_status
atportal_user_profile
```

Every name begins with the prefix `atportal_`. Four of the five continue with `taxonomy_search`, and those four fall into two pairs by name. In the first pair, `atportal_taxonomy_search_request` sits alongside `atportal_taxonomy_search_status`. In the second, `atportal_taxonomy_search_download` sits alongside `atportal_taxonomy_search_download_status`. The remaining tool, `atportal_user_profile`, is the only one whose name does not mention taxonomy search.

These tools belong to a plugin offered by Dun & Bradstreet for marketers and media teams. Its stated job is to let those teams discover and explore audience segments, meaning defined groups that a campaign can target, directly within Claude. The tagline on the listing reads "Discover the Right Audiences Faster."

According to Dun & Bradstreet, more than 80,000 audience segments can be explored through the plugin. The company says that this pool is drawn from across Dun & Bradstreet and its data partners, so the figure covers partner segments together with the company's own.